**Glossary for teams prompting Claude Opus 5**

**Context window.** The span of tokens that the model works with in a request. On Claude Opus 5, 1M tokens is both the default and the maximum, and instruction following, tool calling and reasoning stay consistent across the whole window.

**Effort.** The parameter that sets how much the model thinks. Claude Opus 5 defaults to `high`. The `low` and `medium` levels produce strong quality with a fraction of the tokens and latency of higher settings, and `xhigh` is the step up for demanding coding and agentic work. Your own evals decide which level to use.

**Long-horizon agentic task.** Work that an agent carries through many steps. Claude Opus 5 is particularly strong here, alongside complex agentic coding and enterprise work. It also does well on easier jobs such as single-turn edits, where its lead over prior models is smaller.

**Precision and recall.** In code review, precision is the share of findings that are real, and recall is the share of real bugs that get found. Claude Opus 5 rates high on both and stays accurate at lower effort, which allows a quick pass at review time and a more thorough one later.

**Progress update.** A message that an agent writes to the user during a task. To get less narration from Claude Opus 5, describe the cadence and shape you want; to get more, or a different style, describe the updates and supply examples. Positive examples tend to outperform lists of prohibitions.

**Writer-verifier pattern.** An arrangement in which one subagent (a helper agent given part of the work) produces output and another checks it. Claude Opus 5 coordinates such teams well, with few cases of agents overwriting each other. Cap delegation on cost-sensitive workloads.